Pagination in the Claude Code Analytics API is stable and relies on opaque cursors. The opening request sets `starting_at` and `limit`. The follow-up repeats `starting_at` and puts the cursor from the response's `next_page` field into `page`. `ANTHROPIC_ADMIN_KEY` holds an Admin API key in these cURL calls:

```bash
# First request
curl "https://api.anthropic.com/v1/organizations/usage_report/claude_code?\
starting_at=2025-09-08&\
limit=20" \
  -H "anthropic-version: 2026-10-21" \
  -H "x-api-key: $ANTHROPIC_ADMIN_KEY"

# Subsequent request using cursor from response
curl "https://api.anthropic.com/v1/organizations/usage_report/claude_code?\
starting_at=2025-09-08&\
page=page_MjAyNS0wNS0xNFQwMDowMDowMFo=" \
  -H "anthropic-version: 2026-10-21" \
  -H "x-api-key: $ANTHROPIC_ADMIN_KEY"
```